**The "Call out" rule for anthropic-sdk-python pull requests**

"Call out" is the pull request rule in the CLAUDE.md of anthropic-sdk-python that lists what a contributor should flag explicitly. It names three items: behaviour changes, wire-level changes, and cross-SDK divergence. Wire-level refers to what travels over HTTP, such as the request and its headers. Cross-SDK divergence is a difference between the Anthropic SDK for Python and the other SDKs.